Monthly API credits, which are included with Claude Max, Ultra, and Team plans, stop being issued when the subscriber cancels the plan or gets a refund for it. Credits already on the account are treated differently: they stay usable until they expire. Expiry for these credits comes at the end of each billing cycle.